**Archive**, an option in a Claude project's sidebar menu, hides the project from the sidebar and archives its cloud threads. Any cloud thread that was running or watching a pull request stops. While the project stays archived, its scheduled tasks don't run. A thread running on your computer is not stopped and continues until you click the laptop icon in its header and select **Disconnect**. Projects are in public beta on Pro, Max, Ultra, Team, and Enterprise plans.